A software agency builds warehouse assistants for several clients. One client runs on AWS, another on Google Cloud, and a third on Microsoft's platform. The lead developer wants Claude to reason between lookups for all of them, and asks whether that is a preview limited to one provider.

Thinking across tool calls, where Claude reasons after a tool result before its next step, has stable status on each of these platforms:

- Claude API
- Amazon Bedrock
- Amazon Bedrock (bedrock-runtime)
- Claude Platform on AWS
- Claude Models on Google Cloud (Anthropic managed)
- Claude Models on Google Cloud (Google managed)
- Microsoft Foundry

The AWS client therefore has Bedrock and Claude Platform on AWS to choose from, the Google Cloud client can use either management option, and the third can use Foundry. The feature is also ZDR (zero data retention) eligible, with restrictions applying to Covered Models.